A wedding-planning app's Java backend needs to change one tracing detail in code. Its developer is about to copy every value from the deployment's environment into constants, just so nothing gets lost when he supplies his own settings object.

The Anthropic Java SDK has a starting point made for this. `OpenTelemetryOptions.fromEnv()` returns options that keep what `fromEnv()` read, and he edits a builder derived from them. There are two layers. Top-level options, such as the tracer provider, change through `envOptions.toBuilder()`. Nested trace options, such as the content mode, change through `envOptions.traces().toBuilder()`:

```java
var envOptions = OpenTelemetryOptions.fromEnv();
var options = envOptions.toBuilder()
    .tracerProvider(tracerProvider)
    .traces(envOptions.traces().toBuilder()
        .contentMode(OpenTelemetryContentMode.CONTENT)
        .build())
    .build();
```

The result is passed to `.openTelemetry(...)` on `AnthropicOkHttpClient.builder().fromEnv()`, and no constants need to be duplicated.